The `GCP project` and `Workspace ID` lines in Claude Code's `/status` output help diagnose `Google Cloud authentication failed` when it persists after a credential refresh on Claude Models on Google Cloud (Anthropic managed). The `GCP project` line should name your project. If it names another one or is absent, set `ANTHROPIC_GOOGLE_CLOUD_PROJECT` to your project ID. The `Workspace ID` line should show your workspace ID. If a different ID appears, set `ANTHROPIC_GOOGLE_CLOUD_WORKSPACE_ID`. Restart Claude Code after either change.